**Did Outlook close, or did it freeze?**

A paralegal reports that Outlook "died" around 2:15 while she was using Claude for M365, which runs inside Office apps. She can't say whether the window closed or just stopped responding. Dmitri, the desktop support engineer, needs to know which it was.

Windows Event Viewer separates a crash from a hang. On the paralegal's PC, Dmitri opens Event Viewer, selects **Windows Logs**, then **Application**. He looks near the time of the problem for events from the Office app involved. The four names to watch for are `EXCEL.EXE`, `POWERPNT.EXE`, `WINWORD.EXE`, and `OUTLOOK.EXE`.

In this case he wants `OUTLOOK.EXE` entries close to 2:15. Event 1000 marks a crash, and event 1002 marks a hang. Event Viewer records exist on Windows only.